**Why did a text file get past our file check?**

*I attached a plain text file in a Claude chat and its contents went through even though my server denies everything. Bug?*

Probably not. The Claude app can read a plain text or code file itself and send the text with the message, which it usually does in the unified Claude experience. File checks (beta, Inference hooks, Claude Enterprise) don't see text sent that way, and the same goes for pasted text and voice text. Such text can be stored before your AI security server answers. The app may also upload a copy of the file, but denying that copy might not stop the text from going through.